Installing a library from PyPI and then calling one outside service does not require open internet access in Claude Managed Agents (beta). A cloud environment can let its sandbox reach that one host plus the package manager hosts, such as `pypi.org` and `registry.npmjs.org`. In the Python SDK, with `api.example.com` as the service:

```python
environment = client.beta.environments.create(
    name="api-worker",
    config={
        "type": "cloud",
        "networking": {
            "type": "limited",
            "allowed_hosts": ["api.example.com"],
            "allow_package_managers": True,
        },
    },
)
```

This is `limited` networking. If the agent processes untrusted input, a successful prompt injection could still use an allowed host to copy files out of the sandbox.